**Editing a deck from a phone, and other places to work**

A user away from their computer can request a Claude artifact, look at what comes back, and change a doc, deck, design, or sheet in Claude for iOS or Claude for Android. Other options are Claude on web and desktop, Claude Code, and, until it closes, standalone Claude Design at claude.ai/design. Access through a third-party cloud platform doesn't include artifacts.